**After upgrading `anthropic` to 2.0.0, `client.models.list(betas=[beta])` gives me a `TypeError`. I'm new to this SDK. What did I do wrong?**

The call was valid before, but the signature changed. Version 2.0.0 is the first Claude Python SDK release on API version `2026-10-21`, and in it neither `client.models.list()` nor `client.models.retrieve()` accepts `betas`. Supplying it raises a `TypeError` at runtime, and a type checker will point it out too.

To send beta headers, insert `.beta` into the path:

```python
# Before
page = client.models.list(betas=[beta])

# After
page = client.beta.models.list(betas=[beta])
```

If you build arguments using `anthropic.types.ModelListParams`, be aware that its `betas` key was removed as well. The beta methods return `BetaModelInfo` where the non-beta ones return `ModelInfo`.